**Q: If we run the Claude Office add-ins through our own cloud provider, how many ways are there to hook them up? And do I have to train staff differently for each?**

There are four connection paths for using Claude for M365 (the add-ins for Excel, PowerPoint, Word, and Outlook) with a third-party platform:

- LLM gateway
- Bedrock direct
- Vertex AI direct
- Foundry direct

The choice belongs to the IT admin, who selects one path during deployment. Staff training on the interface does not depend on that choice, because end users see the same interface whichever of the four paths is in place. The paths differ behind the scenes, in how the add-in authenticates and where it sends its requests.